Each listing posted to a second-hand marketplace needs a category tag before it appears in search. Sellers post around the clock in huge numbers, and any delay leaves them staring at a spinner. The current keyword rules file "cello case" under luggage, so the developer wants a model that is quick and cheap enough to run on every post.

Claude Haiku 5.5 is the match on Claude Platform. It is the fastest Claude model and is meant for high-volume, latency-sensitive tasks, where many requests arrive and response time matters. Its model ID is `claude-haiku-5-5`. Prices start from $0.10 per million input tokens and from $0.50 per million output tokens; these are starting prices, so a budget should treat them as the floor. Like every current Claude model, Claude Haiku 5.5 accepts images as well as text, so the listing photo can go in with the title.